Dying cells are strongly indicated by a high share of mitochondrial counts, which is why that metric gets a tighter bound than the 5 Median Absolute Deviations (MADs) used for count depth and gene counts. The bound is 3 MADs, computed on raw percentages with no log transformation. An 8% hard cutoff is added on top for extra stringency; it suits most tissues, but metabolically active cell types need it raised to 10-15%. These mitochondrial filtering settings come from `scverse_qc_guidelines.md` in the single-cell-rna-qc skill of Anthropic's bio-research plugin.